**Interview prep: can someone list the moving parts of tool use in the Claude API? Short version, please.**

Five pieces make up the protocol:

1. A `tool_use` block is Claude's request to run a tool, carrying the tool name, a unique `id` and the structured `input`.
2. A `tool_result` block is what your code sends back after running that tool.
3. `tool_use_id` matching ties each result to its request: the value equals the `id` from the call.
4. `stop_reason` checking tells your code whether a tool call is pending, which shows up as `"tool_use"`.
5. `is_error` signaling marks a result as a failure, with `is_error: true` beside the error text.

A hand-written agent loop touches all five directly. The SDK tool runner, called as `client.beta.messages.tool_runner()` in Python, runs that loop for you.